Critical software that the internet runs on is maintained by people with limited resources, Anthropic observes, and that is its reason for backing open-source projects. In response, the company says it responsibly discloses vulnerabilities when Claude finds them, funds the foundations behind this software, and extends access to capable models. Anthropic lists these measures as "Supporting open-source security," one part of its commitment to cyberdefense.